How believable a roleplay felt, not what it cost, settled the choice of model at one AI sales training startup. Go-to-market staff helped test the conversations, and sales leaders reading transcripts or joining sessions could spot the model with the most believable interactions. The model selected was Claude, which CTO Derek Sessions said "felt the most human and realistic out of the box compared to other models we tested." The startup is Yoodli, and Anthropic's case study notes that roleplay quality was the specific reason several customers chose it.